**Leaving unused MCP tools declared "just in case"**

*Hi all! My script declares everything that our MCP server lists. The agent needs two of those tools today, but extras that never get called cost nothing, surely?*

They do add risk. In Claude Managed Agents (beta), a wrapped tool's name and description enter the model's context as untrusted text, which can influence how the agent uses other tools such as `bash` on the worker host. Declare only the tools that you intend the agent to use. In Python, filter the result of `list_tools()`:

```python
WANTED = {"get_order_status", "list_orders"}
listed = await mcp_session.list_tools()
custom_tools = [
    {
        "type": "custom",
        "name": tool.name,
        "description": tool.description or tool.name,
        "input_schema": tool.inputSchema,
    }
    for tool in listed.tools
    if tool.name in WANTED
]
```

Custom tools default to `always_allow`, so also add a `permission_policy` to each one that you keep.